Smart reports, in-app surveys, and pooled group budgets are three Claude Enterprise features that Anthropic announced as generally available in an article dated October 28, 2026. Whether a given organization can use them depends on its setup: availability varies by configuration, and this includes organizations that have a HIPAA configuration or that use customer-managed encryption keys. Anthropic directed customers to its Help Center for eligibility details and setup steps.